With five minutes before a meeting, a team manager needs to grasp whether a notebook is ready, while its author needs line-level detail on what to fix. The audit report defined by the cookbook-audit skill, in the anthropics/claude-cookbooks repository, serves both readers through four parts.

The Executive Summary comes first, giving the overall score as `X/20`, then 2-3 bullet points of key strengths and 2-3 bullet points of critical issues. Detailed Scoring follows, rating Narrative Quality, Code Quality, Technical Accuracy, and Actionability & Understanding out of 5 each, with a brief justification and specific examples. Specific Recommendations is a prioritized, actionable list of improvements that refers to particular sections. Examples & Suggestions closes the report with excerpts from the notebook and concrete suggestions for improving them.